A legal assistant at a publishing house is tidying files at quarter's end. One letter turned out to concern a dispute the team already tracks. Another was answered and finished with no further action. She asks whether either should be moved or deleted.

Under the litigation-legal plugin in Anthropic's anthropics/claude-for-legal repository, both stay where they are, in `inbound/`, the folder for incoming legal correspondence.

The first letter relates to an existing matter, meaning a dispute in the tracked portfolio. It is linked through the `related_matters` field in `_log.yaml`, the matter log, while its file stays in `inbound/`. The second letter was handled and closed with no matter needed, so it stays in `inbound/` as a record. Not everything that comes in becomes a tracked matter, and closed items remain on file there.